A student working through a long database assignment with Claude Code keeps having small side thoughts, such as what the difference is between two kinds of join. He has been opening a second window for these, because he doesn't want the working conversation cluttered with tangents.

Claude Code has a command for this. `/btw` answers a quick question without adding anything to the conversation history, so he can ask in the session he is already in and then return to the assignment. Keeping asides out of the history matters because Claude re-reads the conversation on every turn and old context keeps counting toward usage. Since a `/btw` exchange isn't added to the history, an instruction or fact that the ongoing work depends on belongs in a normal prompt.